A Compliance API client reading cloud-run sessions may be refused with a 429 and get no real reset time from the response. The wait it is told is one second, which is only a floor, and whatever `anthropic-ratelimit-*` headers appear refer to the shared limit, not to the budget that was exhausted. Exponential backoff is therefore the response to a repeated refusal. This behavior belongs to the second request budget on the remote session endpoints, whose `retry-after` header is fixed at `1`.